`message.content.each` iterates over the content blocks of a Claude response in the Anthropic Ruby SDK, where `message` is the value returned by `client.messages.create`. Content blocks are the pieces that make up the reply. Within the iteration, `puts block.text` writes a block's text, and a trailing `if` limits that to blocks for which `is_a?(Anthropic::Models::TextBlock)` is true.

```ruby
message.content.each do |block|
  puts block.text if block.is_a?(Anthropic::Models::TextBlock)
end
```